The Zoom refresh token, which is exchanged for a new access token, should be treated as single-use, according to the Zoom plugin's OAuth guide for Zoom MCP. Every successful refresh can return a new refresh token. The guide gives three rules: persist the newly returned refresh token atomically with the new access token, stop using the old refresh token after a successful refresh, and avoid concurrent refresh requests against the same stored token.